**Handover note to the engineer taking over the migration agent**

Hi Tomasz,

Here is why the agent's Claude API request has an advisor entry and what its settings do.

Most of the agent's output is routine code that a fast, inexpensive model handles, but the order of migration steps needs better planning. The advisor tool (beta, run server-side) covers that split. Our executor, Claude Sonnet 5 in the top-level `model`, generates most of the tokens and turns to the advisor model for strategic guidance partway through.

```json
{
  "type": "advisor_20260301",
  "name": "advisor",
  "model": "claude-opus-5-5",
  "max_tokens": 4000,
  "caching": {"type": "ephemeral", "ttl": "1h"}
}
```

**Before you lower `max_tokens`:** the 4000 is a limit for each advisor call, and it includes thinking. The written advice shares those tokens with the advisor's reasoning. You don't need to describe the limit yourself, because the server inserts a remaining-tokens budget block into the advisor's prompt and the advisor shapes its output toward the cap.

**Before you delete `caching`:** without that field the advisor's prompt isn't cached at all. With it, each consultation writes a cache entry at the TTL (time to live) we picked, and subsequent consultations in the same conversation read the stable prefix of the prompt.

**If you change the TTL:** the object looks like a cache breakpoint, and `ttl` has two accepted values, `"5m"` and `"1h"`. Dropping `ttl` gives you the default of `"5m"`, so our one-hour setting has to be written out.

Good luck,
Ines